**USD 400, USD 599 and USD 600 in 1099 preparation**

A payee total between USD 400 and USD 599 earns a near-threshold alert that the accountant may choose to check. At USD 600 or above, the payee is flagged for a form, and the kind of payment decides which one. Services from contractors, freelancers and consultants point to the 1099-NEC, while rent, attorney fees and prizes or awards point to the 1099-MISC. These cut-offs are the ones Claude is told to apply by the `tax-season-organizer` skill in Anthropic's small-business plugin when it compiles a US business's year-end 1099 package.